Dmitri inherited administration of a nonprofit's Claude organization and suspects that old spending caps are still in place from a predecessor. He wants to see them all, inspect one, and remove any that are obsolete. The beta spend limits resource in the Anthropic TypeScript SDK, `client.beta.organization.spendLimits`, covers each step.

He starts with `list({ ...params })`, which calls GET /v1/organizations/spend_limits and returns `BetaSpendLimitsPageCursor`, a paged list. A single limit is read with `retrieve(spendLimitID)`, which calls GET /v1/organizations/spend_limits/{spend_limit_id} and returns `BetaSpendLimit`. Removal uses `delete(spendLimitID)`, which sends DELETE /v1/organizations/spend_limits/{spend_limit_id} and returns `SpendLimitDeleteResponse`.

```typescript
// client: Anthropic TypeScript SDK client; spendLimitID: the limit's ID
const limits = await client.beta.organization.spendLimits.list({ ...params });
const limit = await client.beta.organization.spendLimits.retrieve(spendLimitID);
const removed = await client.beta.organization.spendLimits.delete(spendLimitID);
```

`retrieve` and `delete` take only the ID, while `list` takes a parameters object.